# Runbook: the recurring ZDR approval check (Claude API, Python)

**Applies to:** vendors whose end customers apply to Anthropic for zero data retention (ZDR), with one ZDR workspace and one 30-day retention workspace.

**Why it recurs:** Anthropic may withdraw an approval it granted earlier, and the API raises no error for requests that go through the wrong workspace.

## Fetch the profiles

Loop over the stored user profile IDs, one per end customer. Listing profiles won't work here because the list response lacks the approval status. Leave out any beta named `user-profiles-…`, since some of those drop the status too.

```python
client = anthropic.Anthropic()

for profile_id in profile_ids:
    profile = client.user_profiles.retrieve(profile_id)
    print(profile.programs)
```

Read `efs.features.data_retention_exemption.status` inside `programs`.

## If a status isn't `active`

A customer whose status was `active` and no longer is goes back to the 30-day retention workspace. The response doesn't explain the status, so investigate in this sequence:

1. Ask the customer whether the application is in review, declined, or still approved.
2. Confirm with them that the user profile is linked to the organization Anthropic approved.
3. Review your own setup. You need a Legacy ZDR arrangement, Anthropic's approval of your company for Enterprise Frontier Safeguards, and a Claude API organization set to **Customer use** without HIPAA readiness. The Platform Zero Data Retention terms must be accepted, and the profile's `access_type` must be `application`.
4. When the customer is approved but the status remains something other than `active`, ask your account team to have Anthropic check the user profile.